**`DANGEROUSLY_BIND_ALL_INTERFACES` in the MCP Inspector**

`DANGEROUSLY_BIND_ALL_INTERFACES=true` is the opt-in that lets the MCP Inspector bind a wildcard, all-interfaces address. Without it, the Inspector refuses `0.0.0.0`, `::` and every equivalent spelling.

```
DANGEROUSLY_BIND_ALL_INTERFACES=true
```

The variable is not needed to bind one specific address. A specific address is a single deliberate exposure, whereas a wildcard opens every interface at once, the shape that DNS-rebinding attacks target.